**Encryption cuts across the model families**

Picking a Sonnet or Haiku advisor does not guarantee readable guidance from the Claude API's beta advisor tool. Claude Haiku 5.5, Claude Sonnet 5.6 and Claude Sonnet 5.5 encrypt their advice, just as Claude Opus 5.6, Opus 5.5 and Opus 5 do. The same holds for versions 5.2, 5.1 and 5 of both Claude Mythos and Claude Fable. When any of these twelve is named as the advisor in the tool definition's `model` field, a successful consultation returns content of type `advisor_redacted_result`.